**Decision guide: which Claude Code command answers your question?**

Several Claude Code commands gained new views or options on August 25, 2026. Match your question to a row, and check that `claude --version` reports at least the version listed.

| Your question | Command | What was added | Version |
|---|---|---|---|
| Which recurring `/loop` task is using so many tokens? | `/usage` | A Loops breakdown | 2.1.243 |
| What model did a subagent run on? | `/tasks` | Model and effort level per subagent | 2.1.243 |
| Why is my managed settings file having no effect? | `/status` | A `Skipped sources` line | 2.1.243 |
| How do I sign in when my organization doesn't allow API keys? | `/login` | Keyless Console sign-in | 2.1.243 |
| Where are the auto mode classifier rules? | `/permissions` | An Auto mode tab | 2.1.246 |

Choose `/usage` when a loop looks runaway or chatty. The breakdown reported run count, total tokens, tokens per run and last run for every loop.

Choose `/tasks` for subagent questions. The agent detail dialogs received the same model and effort information.

Choose `/status` when a source such as `managed-settings.json` exists but is not applied. The new line listed sources passed over because a higher-precedence managed source was active.

Choose `/login`, then Anthropic Console, then "Sign in with your Console account" to authenticate without a key. It was added as the recommended option, and creating an API key remained available next to it.

Choose `/permissions` to edit auto mode classifier rules as well as read them, since the tab supported both.